Tallying refusals across a set of test prompts cannot be done from OpenAI's dedicated refusal field when the model under test is Claude. A count based on it learns nothing, because Anthropic's OpenAI SDK compatibility layer for the Claude API leaves the field empty in every response. Spoken output has the same gap, so code waiting for audio data there receives none. The two fields in question are `choices[].message.refusal` and `choices[].message.audio`.